Objects in the Zoom Video SDK for Windows are reached by navigation, not built by the app. The Zoom plugin's Windows Video SDK guide explains that they form a tree of singletons, so code moves from a parent object to the child it needs. Every such path begins at the root, which has the type `IZoomVideoSDK` and comes from one call:

```cpp
// Root singleton
IZoomVideoSDK* sdk = CreateZoomVideoSDKObj();
```

That call, `CreateZoomVideoSDKObj()`, is the entry point to the tree.